CLI sign-in is the Claude API authentication method meant for your own computer, as you work. You sign in through `ant`, the command-line tool for Claude Platform, and your code then calls Claude under your identity. Its scope is a single workspace in your Claude Console organization. The sign-in command is:

```bash
ant auth login
```